After a year on the Claude API, a real-estate appraisal company moves its report generator to Microsoft Foundry. The engineers wonder whether their logic for continuing interrupted reports survives the move.

That logic relies on Resumable Messages, which continues a stopped turn with a resumption token. The feature is in beta on all of these platforms:

- Claude API
- Microsoft Foundry
- Claude Platform on AWS
- Amazon Bedrock, except AWS GovCloud
- Amazon Bedrock (`bedrock-runtime`), through InvokeModel only and except AWS GovCloud
- Claude Models on Google Cloud, both Anthropic managed and Google managed

Two details need checking after the move. A cloud platform request still has to send the beta header `resumption-2026-10-08`, in the way that the platform accepts beta features. The resumption token also counts toward that platform's own request size limit.